Stream a turn, inspect why it stopped, run tools if appropriate, record both sides, and repeat: these steps let a Python program drive Claude API tools itself while showing tokens as they arrive. The history update has a fixed order, with `response.content` as the assistant message followed by `tool_results`, the tool outputs, as the user message. This `while True:` structure around `client.messages.stream(...)` is the manual streaming tool loop, intended for applications that are not using the tool runner.

```python
with client.messages.stream(
    model="claude-opus-5-6", max_tokens=64000, tools=tools, messages=messages
) as stream:
    for event in stream:
        ...
    response = stream.get_final_message()  # then branch on response.stop_reason

# on a tool turn:
messages.append({"role": "assistant", "content": response.content})
messages.append({"role": "user", "content": tool_results})
```